`autoCompactWindow` is a Claude Code settings key that sets the auto-compact window, the fill level that triggers conversation compaction, for every model. It goes in a settings file such as `~/.claude/settings.json`:

```json
{
  "autoCompactWindow": 200000
}
```

The key yields to a more specific value. When a window has been saved for a particular model with `/autocompact`, that saved window wins over `autoCompactWindow` in the same file for that model.